**Q: We were having a great spoken brainstorm, and then Claude just went silent and won't answer anymore. Did I break something?**

When Claude stops responding in voice mode, begin by checking whether you've hit your usage limits. Voice conversations count toward the regular limits of your subscription plan. Tasks that you give Claude by voice on Pro, Max, Ultra, and Team plans, such as making slides, count too and may bring you to the limit sooner than a regular voice conversation would.

If limits aren't the issue, leave voice mode and then enter it again. Also confirm that your internet connection is stable.